**Naming, launching and installing the MCP Filesystem Server**

The label that a user sees in Claude Desktop for the MCP (Model Context Protocol) Filesystem Server comes from the key of its entry in `claude_desktop_config.json`, which is `"filesystem"` below. Launching the server is the work of Node.js's npx tool, selected by `"command": "npx"`. Installation of the server package is confirmed automatically by the first argument, `"-y"`.

```json
{
  "mcpServers": {
    "filesystem": {
      "command": "npx",
      "args": [
        "-y",
        "@modelcontextprotocol/server-filesystem@2.4.1",
        "/Users/username/Downloads"
      ]
    }
  }
}
```